**Q: So here's my setup: my Zoom RTMS webhook handler gets the event, does all its setup work, and then returns a response. Sometimes I see the same stream attempted twice. How should the handler be written?**

Flip the order. The Zoom plugin's RTMS 5-Minute Preflight Runbook, from anthropics/knowledge-work-plugins, says an RTMS webhook handler should respond `200` immediately and do its heavy work asynchronously. The reason matches what you're seeing: slow webhook responses can trigger retries and duplicate stream attempts. The runbook adds a third item to the pattern, which is to verify the webhook signature if a secret token is configured. Acknowledge the webhook right away, move the setup work off the request path, and check signatures whenever you have that token set.